`build_request_messages` is the function in `commerce_common/prompt_assembly.py` (anthropics/commerce-agents repository) that places the rolling conversation breakpoint for the reference agents.

```python
build_request_messages(messages, rolling_breakpoint=...)
```

It puts the cache mark on the last persisted block, and it does so on the outgoing request only. Because of that mark, the following call can read the earlier rounds of the conversation from cache, and those rounds include search payloads.